**`mid-conversation-system-clear-at-2026-08-21`: the header for one-turn reminders**

This Claude API beta header lets a system message carry `clear_at: "next_user_message"`, which makes it a turn-scoped system message: a reminder that Claude reads for one turn. In a tool loop, its position is after the user message holding the `tool_result` blocks.

```json
{
  "role": "system",
  "clear_at": "next_user_message",
  "content": "Run the linter before you report that a task is done."
}
```

One model needs restraint. On Claude Sonnet 5.5, don't send such a reminder after every tool result.